Anthropic's financial services plugins work across both Claude and Claude Code. They support workflows such as financial modeling, equity research, investment banking, private equity, and fund administration. One caution applies to what they produce: AI-generated financial analysis should always be reviewed by qualified professionals before it is used in decision-making.